# Questions and Answers: The Teacher's Role on Dolly's Platform

Dolly is a small education company whose platform, built on Claude in Amazon Bedrock, grades assignments, generates lesson content and produces progress reports for UK teachers. These answers draw on Anthropic's case study and on the statements of Owen Morgan, Dolly's co-founder and CTO.

**Can a teacher change what the AI produces?**
Yes. "Teachers always have the final say," Morgan said. "They can edit any content or feedback before sharing it with students."

**Is Dolly meant to take over from teachers?**
Morgan described Dolly as "an assistant, not a replacement." He said that the company's goal is "to help teachers do what only humans can do," with teachers concentrating on insight, creativity and genuine care while Dolly handles repetitive tasks.

**What happens to work that students write by hand?**
Dolly converts it to digital text with Claude's vision features.

**Are a student's mistakes corrected during that conversion?**
No. Morgan said that the process preserves the original formatting, spelling errors and grammar mistakes. The teacher ends up with an accurate digital copy of the physical assignment.

**What was Dolly working toward at the time of the case study?**
Morgan named personalized learning at scale as the next focus. Two directions were described. One was a vision of Claude in Amazon Bedrock helping to generate assignments fully tailored to an individual student's ability, prior knowledge and engagement patterns. The other, which the team was developing, was support for inquiry-based learning, in which AI scaffolds open-ended questions and practical tasks aligned with proven educational frameworks.